**Q: I've been writing Claude Code plugin hooks in bash for a while. If prompt-based hooks are the recommended direction, is there any reason left to keep command hooks?**

There is. The plugin-dev toolkit's hook migration guide, in the anthropics/claude-plugins-official repository, concludes that migrating to prompt-based hooks, where an LLM evaluates natural language criteria, makes plugins more maintainable, flexible and powerful. It also says to reserve command hooks, the script-running kind, for two jobs: deterministic checks and external tool integration. The guide's example of a deterministic check is a script that denies files above a size limit. Its example of tool integration is a script that runs a security scanner and exits with code 2 when the scan fails.